**`client.beta.environments.work.heartbeat`** sends a heartbeat for one piece of environment work in the Anthropic TypeScript SDK's beta namespace. The work ID comes first and a parameters object second. The request is POST /v1/environments/{environment_id}/work/{work_id}/heartbeat. Its return type is `BetaSelfHostedWorkHeartbeatResponse`, unlike `ack` and `stop` on the same object, which return `BetaSelfHostedWork`.

```ts
client.beta.environments.work.heartbeat(workID, { ...params })
// -> BetaSelfHostedWorkHeartbeatResponse
```